**Where the results of the monday CRM plugin end up**

Aiko directs a recruiting agency whose staff work in monday all day. She is considering letting them manage deals through Claude, but she has one worry: if the output stays in a chat window, someone will have to copy it over by hand before colleagues can see it.

The Claude marketplace listing for the monday CRM plugin speaks to this. It states: "Every skill writes back into monday as a real update, doc, or dashboard." A skill here is one of the jobs the plugin performs, and the listing names jobs such as a ranked deal briefing, a forecast dashboard and turning meeting notes into deal updates.

By the listing's account, whichever skill Aiko's staff use, the result lands in monday in one of three forms: an update, a doc or a dashboard.